A wedding DJ reports that a playlist-building assistant handled his request well last month, and he wants the same setup for a new event. The agent has been edited several times since then. The developer is about to retype the old configuration from memory.

Claude Managed Agents (beta) lets a session name the agent version that it runs. Her code currently passes a bare ID string to `client.beta.sessions.create`, and that form runs the agent's latest version:

```python
agent="agent_abc123"
```

To run a specific version, she passes a pinned reference made of `type`, `id` and `version`:

```python
agent={"type": "agent", "id": "agent_abc123", "version": 4}
```

She can look up the agent's versions with `client.beta.agents.versions.list` in the Python SDK. Sessions for other customers can keep the bare string and continue to start on the newest version.